Running Claude Opus 5.6 and Claude Sonnet 5.6 side by side on Microsoft Foundry under one shared hosting arrangement leaves a single candidate. Sonnet 5.6 accepts either of Foundry's two hosting options, while Opus 5.6 accepts just one of them. The option they have in common is Hosted on Anthropic. A project that settles on Hosted on Azure can still use Sonnet 5.6 there, but it cannot add Opus 5.6 under that same option.